**Anatomy of an RBAC role permission**

In the Claude API, which offers its RBAC Roles API to Claude Enterprise organizations only, a role's permissions come from `GET /v1/organizations/rbac_roles/{rbac_role_id}/permissions`. Each element of the response's `data` array is an RBACRolePermission: a pairing of a `resource` (what the permission applies to) with an `action` (what it grants there), plus a `type` that is always `"rbac_role_permission"`.

The `resource` is a tagged union, meaning that its own `type` names the kind of resource and decides which identifier fields appear. The vocabulary of `action` follows the resource as well.

| `resource.type` | Identifier fields | Possible `action` |
|---|---|---|
| `organization` | `organization_id` (a UUID) | product-feature entitlement, admin-panel permission entitlement, or blanket mode |
| `connector_tool` | `connector_id`, `tool_name` | tool-access action |
| `connector_scope` | `connector_id`, `scope` | scope action |
| `connector` | `connector_id` | tool-access, scope, or authentication-method action |
| `all_connectors` | none | tool-access, scope, or authentication-method action |

Organization grants come in three families. A product-feature entitlement is a value such as `chat`. An admin-panel permission entitlement matches the pattern `permission_*`. A blanket capability-access mode is either `capability_access_all` or `capability_access_all_ga`.

Connector grants draw on three smaller vocabularies. The tool-access actions are `use` and `always_allow`. The scope action is `grant`, which on a `connector_scope` row means that the role may receive the named OAuth scope when tokens are minted for the connector. The authentication-method actions are `interactive` and `managed`, and they belong to the two broad resource kinds, `connector` and `all_connectors`, which can carry any of the three connector vocabularies.